Inches are what a parish office administrator thinks in, yet the script that produces the weekly schedule in Word has table sizes like 4680. He wants to know what unit that is and how much room the page gives him.

Table widths in the `docx` JavaScript library are given in DXA, which means twentieths of a point. According to `docx-js.md`, the docx skill tutorial in the resume-generator demo of anthropics/claude-agent-sdk-demos, 1440 DXA equals 1 inch, and a Letter-size page with 1-inch margins has a usable width of 9360 DXA. That figure holds for those margins, set in the section's properties like this:

```javascript
properties: { page: { margin: { top: 1440, right: 1440, bottom: 1440, left: 1440 } } }
```

His 4680 is half of 9360, so two such columns fill the usable width. A cell states the unit explicitly with `width: { size: 4680, type: WidthType.DXA }`.